A security engineer wants a scanning script in her Claude Code plugin to run only during release week. She doesn't want to edit the plugin's hook configuration each time she turns it on or off.

The plugin-settings skill in Anthropic's plugin-dev toolkit calls this the "Temporarily Active Hooks" pattern. Its use case is enabling or disabling hooks without editing `hooks.json`, which requires a restart. The hook script exits early when its `.local.md` settings file is missing or when the `enabled` flag in that file's YAML frontmatter is not `true`:

```bash
#!/bin/bash
STATE_FILE=".claude/security-scan.local.md"

if [[ ! -f "$STATE_FILE" ]]; then
  exit 0
fi

FRONTMATTER=$(sed -n '/^---$/,/^---$/{ /^---$/d; p; }' "$STATE_FILE")
ENABLED=$(echo "$FRONTMATTER" | grep '^enabled:' | sed 's/enabled: *//')

if [[ "$ENABLED" != "true" ]]; then
  exit 0  # Disabled
fi

# Run hook logic
```

She controls the scan through the `enabled` line in `.claude/security-scan.local.md`.